"Why should we replace three separate report jobs with one?" an operations director asks her developer, who has proposed generating the quarterly spreadsheet, slide deck and written report in sequence with Claude.

The developer is describing a Claude Skills pipeline, which chains Anthropic's Excel (`xlsx`), PowerPoint (`pptx`) and PDF (`pdf`) Skills in a single automated workflow. The Claude Cookbook notebook "Claude Skills for financial applications", published October 15, 2025, lists four key benefits of the approach:

- Consistent data across all documents
- Reduced total generation time
- Token usage optimization
- Scalability to multiple report types

The first point speaks to the director's complaint that slides and spreadsheets sometimes disagree, and the last covers her plan to add other reports later. The notebook's example is written in Python for Anthropic SDK 2.0.0 or later, and it runs the Excel step first, then PowerPoint, then PDF.